**Python example: cached system prompt plus automatic compaction**

*Q: I'm new to the Anthropic Python SDK. How do I turn on automatic summarizing of long chats and keep my system prompt cached in the same call?*

Use the beta Messages endpoint with threshold compaction, which summarizes older context once input tokens reach a threshold. Pass `system` as a list of text blocks so that you can attach `cache_control`:

```python
client = anthropic.Anthropic()
messages = [{"role": "user", "content": "Help me build a website"}]
response = client.beta.messages.create(
    betas=["compact-2026-01-12"],
    model="claude-opus-5-6",
    max_tokens=16000,
    system=[
        {
            "type": "text",
            "text": "You are a helpful coding assistant...",
            "cache_control": {"type": "ephemeral"},
        }
    ],
    messages=messages,
    context_management={"edits": [{"type": "compact_20260112"}]},
)
```

The `compact_20260112` edit opts this `claude-opus-5-6` request in to compaction, and `betas` carries the beta header. The breakpoint caches the system prompt separately, so a compaction writes only the summary as a new cache entry.